A junior associate at a tax practice hears partners mention an AI assistant from one of the firm's research vendors. Before she sits through a demo, she wants to know who makes it and whether many professionals actually use it.

The product is CoCounsel, the AI-powered platform from Thomson Reuters, a company that builds software and research tools for legal, tax, accounting and compliance professionals. Anthropic's published Q&A with Thomson Reuters CTO Joel Hron reported that CoCounsel had recently crossed one million users, which the piece described as making it one of the most widely adopted AI tools in professional services. Anthropic also notes that Thomson Reuters uses Claude in Amazon Bedrock as part of its strategy to power CoCounsel.